On the Claude API and on Claude Models on Google Cloud (Anthropic managed), a multi-turn application can stop a remote MCP server's tool changes from breaking its conversation by pinning the tool list. Three habits are needed with the beta MCP connector. Assistant messages go back exactly as received, without removing their `mcp_tool_listing` blocks. Any logic that reads `content[0]` steps past those blocks. Every request, not only the first, swaps the flag `mcp-client-2025-11-20` for the pinning beta:

```python
betas=["mcp-client-2026-09-15"]
```